**I keep mixing up `_additionalProperties()` and `_id()` in the Anthropic Java SDK. Both start with an underscore and both seem to be about raw JSON. How do they differ?**

They reach different parts of the response. `_additionalProperties()` gathers the undocumented properties into a `Map<String, JsonValue>`, and you fetch one by name with `get(...)`. A method like `_id()` is a property's own underscore-prefixed method, and it hands back that property's raw JSON value wrapped in a `JsonField`.

```java
import com.anthropic.core.JsonField;
import com.anthropic.core.JsonValue;
import com.anthropic.models.messages.Message;
import java.util.Map;

Message message = client.messages().create(params);

Map<String, JsonValue> extras = message._additionalProperties();
JsonValue extra = extras.get("secretProperty");

JsonField<String> id = message._id();
```